**When iOS Simulator tools disappear after a sandboxing rollout**

Developers on Claude Desktop v5.1231.0 or later may lose Claude's iOS Simulator tools once an administrator deploys Anthropic's example managed-settings policy for requiring Claude Code Bash sandboxing, the operating-system limits on what Claude's shell commands can write to and connect to. Whether the tools turn off depends on where that policy is deployed. An administrator whose developers need them can keep them on, accepting that any build or app Claude launches through those tools is not sandboxed. The key for this is `allowMobileSimulatorToolsOutsideSandbox`, and the value is `true`.